**I'd like Claude to open pages and fill in forms for me, and my account goes through bedrock-runtime. Could you break down by family which versions I'm allowed to pick?**

The feature you want is the browser use tool, declared as `browser_toolset_20260801`, with the browser running in your own application. On Amazon Bedrock (bedrock-runtime), the Messages API supports it for these models:

- **Haiku:** Claude Haiku 5.5
- **Sonnet:** Claude Sonnet 5, 5.5, and 5.6
- **Opus:** Claude Opus 4.8, 5, 5.5, and 5.6
- **Fable:** Claude Fable 5, 5.1, and 5.2
- **Mythos:** Claude Mythos 5.1 and 5.2

The total is 13. Claude Mythos 5 is not on this platform's list, even though Claude Mythos 5.1 and 5.2 are.